**Running a Claude Code cloud session on a self-hosted environment**

An ID that begins with `ccpool_` identifies a self-hosted environment in Claude Code. To have a new cloud session run on such an environment, pass that ID on the command line with the `--environment <environment-id>` flag, as in `claude -p "Fix the login bug" --environment ccpool_abc123`. The minimum version is Claude Code v2.1.224. Not every other flag can accompany it, because certain flag combinations are rejected.